Only one of the four properties may be dropped when a developer describes a remote Model Context Protocol (MCP) server to Claude's Messages API, and that one is `authorization_token`. The other three, `name`, `url` and `type`, must be present, all four take strings, and `type` currently has to be `url`. The object below, which omits the token, is a server definition for the `mcp_servers` array of the MCP connector (beta).

```json
{
  "type": "url",
  "url": "https://example-server.modelcontextprotocol.io/sse",
  "name": "example-mcp"
}
```